Lyrenth is a plugin listed in the Claude marketplace for reading web pages. Given any public URL, it produces what it calls an AIDocument: the page's content as clean Markdown, together with its title, description and structure. Navigation and boilerplate are stripped out along the way. The listing sums up the plugin in one line: "Read any web page as a clean, token-efficient AIDocument."